Oldest-first or alphabetical results can't be requested from the Claude Tag API, the beta API that Claude Enterprise organizations use to manage Claude Tag in Slack. Whichever list you fetch, such as your Bundles or a workspace's channels, the API returns it in a single fixed order, beginning with the latest item. The field behind that order is `created_at`, which appears as `CreatedAt` in C# and Go and as `createdAt` in Java and PHP.